At a university, a systems engineer is writing a scheduled job that sets up Zoom meetings from the registrar's server. Her question is how that server gets the credential it needs to call Zoom.

According to the partner-built Zoom plugin in Anthropic's knowledge-work-plugins repository, the answer is a Server-to-Server (S2S) OAuth access token. Its guide "Server-to-Server OAuth With Webhooks" says these tokens are minted using `account_credentials`, and it assigns the job of minting them correctly to the plugin's zoom-oauth skill.

Once the token exists, the backend uses it to make server-side Zoom REST API calls that create or update resources, which is the purpose of the zoom-rest-api skill. The guide has the backend request an S2S access token periodically. The token serves those REST calls; webhooks that Zoom pushes to her endpoint don't use it.